**Our network team only plans to allow traffic from the Claude Desktop app itself for our Claude for Government deployment. Is that enough?**

It isn't. A fleet deployment of Claude Desktop for Claude for Government has to allow both the app and users' browsers to reach the required hosts. The hosts are listed in the Claude for Government documentation, so give your network team that list and ask them to cover both kinds of traffic.

The browser is part of normal use: when a user chooses Sign in with your organization, Claude Desktop shows a pairing code and the user finishes sign-in in the browser.